**Loading a Claude Code cloud session from its last compaction**

Compaction in Claude Code summarizes a session's earlier messages. When a cloud session is continued in the terminal, Claude Code can load it from the session's most recent compaction, and the messages that compaction summarized are then absent from what was loaded. Claude Code tells the user with this notice:

```text
Loaded from the session's last compaction, so the messages it summarized aren't here.
```